**Handover note: the keys behind our Activity Feed integration**

You now own the job that reads the Claude Compliance API Activity Feed, the organization's log of activity events. Here is what to know about its credentials.

**Lifetime and deletion.** Compliance Access Keys do not time out, so replacing them is on us. They are removed under **Keys** on the claude.ai API settings page (**API** under **Organization settings**). Console Admin API keys are removed in the Claude Console at `platform.claude.com/keys/admin-keys`.

**Routine rotation.** A deleted key fails on the next request, with no grace period. Create the replacement with identical scopes, move the job over, confirm its calls succeed, and only then delete the old key. Keep the stored pagination cursors: they are scoped to the organization, so they survive the swap. A replacement Console Admin API key also picks up the Safety Cases scopes if the Safety Cases API is available when you create it.

**A leak.** Delete the key immediately, audit the feed for its `compliance_api_accessed` activities, and rotate any downstream credentials it could reach. For an Admin API key, run both searches below and do the matching in our client:

| Calls made to | Query | `actor.type` | ID field |
| --- | --- | --- | --- |
| Compliance API | `activity_types[]=compliance_api_accessed` | `api_actor` | `actor.api_key_id` |
| Admin API | without that filter | `admin_api_key_actor` | `actor.admin_api_key_id` |

The two IDs for one key have different prefixes, so one value will not match both fields. Do not report a key as unused because the first search is empty; certain Compliance API calls leave nothing in the feed even when they succeed.